An operations lead at a consultancy is asked to shortlist add-ons for a bid team that uses Claude. He has a minute per entry and needs to know what each one would let the team do.

For the AutoRFP.ai connector, the Claude marketplace listing gives a one-line summary: "Search your RFP content library, check live project status, and draft with approved answers in Claude." That sentence names three jobs. The first is finding material in the team's library of RFP content. The second is seeing where live projects stand. The third is writing with answers that have already been approved. All three happen in Claude. His note to the team should also record that the connector requires an AutoRFP.ai account.